The mobile app of a grocery meal-kit service has shown a maintenance banner for an hour. Its substitution-suggesting agent runs on self-hosted Claude Managed Agents, the previous release has just been redeployed, and a developer's plan is to reconnect the app and see whether complaints arrive.

A short check comes before any client traffic. The order after redeploying the old release is:

1. Restart any port-forward and any workers that were stopped for the rollback.
2. Start a session and ask the agent to run a command.
3. If the command runs, start the clients again.

A running command is the signal for lifting the banner. If that check fails, or if an earlier rollback step failed, the developer troubleshoots the deployment. Idle cleanup, the deletion of a session's `/workspace` files after a set idle time, isn't part of this restart; turning it back on is a later step.